Whose words can turn a denial into an approval in a Claude Managed Agents (beta) multiagent session? Not those of the primary thread's agent when it writes to a subagent, because such messages don't count as your intent. Nothing else in the subagent's thread counts either, as your client posts no messages there. The input that can lead the server to allow a call it would otherwise deny is your own `user.message` events, under the `auto` permission policy.